**Which compliance event shows a deleted user profile?**

That is `platform_user_profile_deleted`, returned by the Compliance API at `GET /v1/compliance/activities`. It records that a user profile was deleted, and its `user_profile_id` string holds the tagged ID of the deleted profile, which tells you which one is gone. The activity also has an `actor`, along with the optional `id`, `created_at`, `organization_id` and `organization_uuid` fields.

Don't confuse it with `account_deleted`, a separate activity type in the same feed. `account_deleted` covers user-initiated self-service account deletion, while `platform_user_profile_deleted` concerns a user profile identified by `user_profile_id`.